A technical writer named Tomás is drafting the closing cell of a Claude cookbook notebook and has only a sentence thanking the reader. He needs to know what a proper ending should contain before he opens a pull request.

The cookbook-audit skill in Anthropic's claude-cookbooks repository, which reviews notebooks against a rubric, says a conclusion must include four elements. The first is a recap that maps back to the learning objectives, the "By the end of this cookbook, you'll be able to..." bullets from the introduction. The second is a summary of the key points accomplished. The third is application guidance: how to apply the lessons to the user's own context. The fourth is next steps, meaning related resources or ideas to pursue. The recap exists because the skill treats learning objectives as a contract, stated upfront and then mapped back to in the conclusion.